A fallback credit token is missing from some refusals on the Claude Messages API (beta `fallback-credit-2026-07-01`), so retry code can't assume it has one. In the Python SDK, `anthropic.omit` drops the parameter when the token is `None`:

```python
client.beta.messages.create(
    model=model,
    max_tokens=1024,
    cache_control={"type": "ephemeral"},
    messages=messages,
    fallback_credit_token=token or anthropic.omit,
    betas=["fallback-credit-2026-07-01"],
)
```

The retry on the other model then goes out with no token. Be aware that such a retry can run server tools a second time and bill them a second time.